**Setting the stream idle timeout in Claude Desktop**

Administrators gained control of Claude Desktop's stream idle timeout with the release of v1.44121.1 on 2026-09-02. The setting is a single integer. Where configuration is written as JSON, as for non-MDM users or Bootstrap, the value goes at `inference.streamIdleTimeoutSec`. Where it is pushed by device management into a plist or the registry, the matching key is `inferenceStreamIdleTimeoutSec`.